# Troubleshooting: a private Claude Code marketplace stops updating, with no error

**Symptom.** Background auto-update (Claude Code's unattended refresh of marketplaces and plugins after a session starts) is on for a private plugin marketplace on an HTTPS remote. Installed plugins still run, but new releases don't arrive and nothing asks for a password.

**Likely cause.** The machine's git credential helper, the program that supplies git with credentials, needs to prompt. It can't do so in the background, so the update fails quietly. Claude Code leaves the existing checkout in place, which is why the plugins keep working from the last synced state.

**Fix.** Sign in to the helper ahead of time so that it holds a credential for the host. On GitHub, run these two commands in order:

```bash
gh auth login
gh auth setup-git
```

Any helper that can hand over a stored credential without prompting authenticates the background check. Git Credential Manager, the macOS Keychain helper and `git-credential-store` all behave this way, but only once they hold a credential for the host in question.

**"I already set `GITHUB_TOKEN`."** An environment variable holding a GitHub token, or any other provider's token, doesn't authenticate the background check on its own. The token has an effect only when a credential helper passes it to git. The `gh` CLI's helper is one that does, and it reads `GH_TOKEN` and `GITHUB_TOKEN`.

**What to tell the marketplace owner.** Nothing in the catalog fixes this. Claude Code has no git token of its own, and `marketplace.json` has no field for one, so the credential has to be on each user's machine.